`listen_addr: ":8080"` sets the port on which the proxy listens in the MCP tunnels quickstart for Claude Platform (research preview). The stack's other tunnel container, `cloudflared`, is pointed at the same port by its command and joins the proxy's network through `network_mode`:

```yaml
command: tunnel --no-autoupdate run --url http://localhost:8080
network_mode: "service:mcp-proxy"
```

The `listen_addr` line sits in `config/mcp-proxy.yaml`, and the two lines above belong to the `cloudflared` service in `docker-compose.yaml`.